**Switching models and rechecking how time is reported**

Moving a Claude Platform agent to another model can change where its elapsed-time note belongs, because acceptance of system messages in the middle of a conversation depends on the model. If the new model does not take them, the time goes at the end of the newest user message, and earlier readings stay as sent. If it does take them, the better option is to send the time as its own new message, namely a mid-conversation system message, which is the preferred carrier.